Machine learning engineers at Block can create sophisticated data features without knowing the company's backend systems in depth, according to Anthropic's case study. The reason is an MCP server, one of the connectors Block builds to link internal tools to its agent codename goose, which instructs the LLMs on Databricks, Claude among them, in writing code and submitting it to the right place. That destination is Beacon, an internal Block service.